**Q: How much AWS permission does the Claude apps gateway container need on ECS?**

Very little. In the AWS example with Amazon Bedrock as the model upstream, the gateway runs under its own ECS task role, `claude-gateway-task`, and that role can do one thing: invoke Claude models on Bedrock. Its policy allows three actions: `bedrock:InvokeModel`, `bedrock:InvokeModelWithResponseStream` and `bedrock:CountTokens`. The role's trust policy lets ECS tasks assume it:

```json
{
  "Version": "2012-10-17",
  "Statement": [{
    "Effect": "Allow",
    "Principal": { "Service": "ecs-tasks.amazonaws.com" },
    "Action": "sts:AssumeRole"
  }]
}
```

Pulling the image and reading secrets belong to a separate execution role. If your upstream is Claude Platform on AWS instead of Bedrock, the IAM permissions differ from these Bedrock-scoped ones.